**Q: I saw something called Rootly in the Claude marketplace. What is it for?**

Rootly is a plugin listed in the Claude marketplace on claude.com. Its listing describes its scope as "Incident response, alert triage, deploy checks, service health, on-call, communications, and retrospectives." Those seven areas run from before an incident, when a deploy is checked or an alert is assessed, to after it, when a post-incident review is prepared. The plugin is made up of skills, each handling one kind of task, and slash commands such as `/alert` and `/handoff`. Its marketplace page has an "Add to Claude" link.